# How to build a "what is Claude doing" panel from streamed thinking

An agent interface often shows a status area while Claude reasons. On the Claude Messages API, that text comes from `thinking_delta` events, which carry the text of a thinking block's `thinking` field.

1. **Pick the thinking display setting.** It decides what text the deltas hold.
   - `"titles"` (beta) sends short thinking titles that say what Claude is working on, never more than one per delta.
   - `"updates"` (beta) sends only the progress updates that some models write between tool calls.
   - `"summarized"` sends a summary of the reasoning. Depending on the model, it streams during thinking or arrives once the reasoning is over.
   - `"omitted"` sends no text.
2. **Check the default.** Claude 4.7 and later models, as well as Claude Mythos Preview, use `"omitted"` unless told otherwise, which leaves a panel with nothing to show.
3. **Skip empty strings.** Under `"omitted"` or `"updates"`, a block that holds reasoning still emits at least one `thinking_delta` whose `thinking` is empty, followed by its signature. Blocks that do have text can also begin with empty deltas, so an empty first delta does not prove that the block is blank.
4. **Treat the signature separately.** A `signature_delta` arrives just before `content_block_stop`. Its `signature` is what the API uses to verify the block's integrity.

This Python handler takes each event's parsed JSON data and a dictionary for signatures:

```python
def on_event(event, signatures):
    if event["type"] != "content_block_delta":
        return
    delta = event["delta"]
    if delta["type"] == "thinking_delta" and delta["thinking"]:
        print(delta["thinking"], flush=True)
    elif delta["type"] == "signature_delta":
        signatures[event["index"]] = delta["signature"]
```